**25 hours riding on one lunch question**

Twenty-five hours is what a half-hour daily break adds up to for five people over two weeks, and those hours are at stake if lunch is subtracted twice or never subtracted. An uploaded timesheet gives no visible clue about whether the break has been removed already. To settle it, Claude asks the owner a single time whether the sheet takes out lunch, uses that answer consistently, and records the choice in the payroll run sheet. The rule comes from the payroll-prep skill in Anthropic's Small Business plugin.